`ant auth logout` comes in two forms for cleaning up after `org:admin` work on a Claude Console organization, and each revokes tokens on the server. Given `--profile` and a name, it deletes the credential of that single profile; choose it when you have switched back to another profile and won't need the credential for your next admin session. Given `--all`, it removes every profile and credential of the Claude Platform `ant` CLI; choose it when no other profile exists, so the one you signed in under doesn't remain active.

```bash
ant auth logout --profile admin
ant auth logout --all
```